**Q: I'm new to privacy work and the categories feel abstract. Does the privacy-legal plugin's policy-monitor skill give a concrete case of a REQUIRED policy update?**

It gives one hypothetical. A privacy policy says "we collect name, email, and payment information" and says nothing about location. Meanwhile a PIA (privacy impact assessment) approved the collection of location data. The policy-monitor skill, part of the privacy-legal plugin in anthropics/claude-for-legal, treats that as a REQUIRED update, because the company is collecting data it hasn't disclosed. The case matches the skill's definition of REQUIRED: either the policy makes a commitment that the reviewed output contradicts, or processing is occurring that the policy doesn't cover at all, so that not updating creates a material misrepresentation.